**Q: The Claude in Academy toggle for our Enterprise org shows as off. So it stays off unless somebody flips it, right?**

Not necessarily. Claude in Academy, the Team and Enterprise setting that lets users use Claude inside Claude Academy, turns on by default starting December 10, 2026 for any organization that hasn't chosen a setting, even if it displays as off before that date. An explicit choice is different: if an Owner or Primary Owner has already turned it on or off, that choice is kept.

Two groups are exempt from the automatic switch. Organizations that use customer-managed encryption keys (CMEK) and K-12 organizations with FERPA protections remain off until an Owner or Primary Owner turns it on. Organizations with a HIPAA-ready configuration, or that run Claude through their own cloud provider, can't use it at all.